**Q: I want an agent on the Claude API that can answer things like "compare this quarter's earnings across the top five cloud providers." Search alone gives me links, not a comparison. What should I add?**

Add the code execution tool next to web search. That pairing is the research agent pattern on Claude Platform: search finds the sources, and code execution handles analysis and synthesis. The agent searches for the data, then writes Python to process it, tabulate it or visualize it. Your earnings question needs two things at once, up-to-date information and nontrivial computation over that information, and questions with both needs are the ones this combination fits well. Put both tools in the same `tools` array of the request.